**Everything else is off and the values still won't apply**

Owen administers developer laptops for a small agency. He wrote a Claude Code mod that returns several settings keys from a `settings.read` hook, the hook that answers when Claude Code reads settings. The values never took effect. The debug log shows `settings.read: refused to the engine`, the reason isn't in his code, and he has turned off every other mod, one per run. The line is still there.

At this point a Claude Code settings file is the right place for those keys. The line means Claude Code's request for settings was refused and every hook's value was discarded, so nothing his hook returns can apply. Values in a settings file still apply while this line appears. Owen lists the keys his hook returns and sets each of them in a settings file.